Post-cutover confirmation is the check, made after a cost change to a Claude API application goes live, that the change really reduced spend. It is a per-project read of the Usage and Cost Analytics API, whose reports cover the whole organization. The read can be attributed only when the project's traffic is distinguishable from everyone else's. With an API key shared across projects, the traffic is blended and the confirmation becomes unattributable, which is why a per-project key or workspace is recommended as a measurement prerequisite.